**We're migrating our Claude travel-planning agent to a new model. I thought an eval only tells you whether answers are good. Would it show the agent getting slower or wordier?**

It can. Output quality is one thing an eval measures, but the runner can also log side-channel metrics for every case, meaning measurements kept next to the quality grade. The ones relevant to your migration are:

- latency
- cost
- tool-call count
- output length, in words or in tokens

Because these are recorded per case, you can compare them before and after the change and notice, for example, an itinerary request that now takes more tool calls or produces a much longer response. Choose the ones that matter for this product flow.